The connect form for the Claude Tag Notion connector has two fields. "Claude's integration secret" takes the internal integration secret from Notion, meaning the secret of the integration created for Claude. "Allowed websites" comes preset to `api.notion.com`. The form appears after an admin clicks Add and selects Notion under Organization settings > Claude Tag > Claude's connectors.